**Q: My Zoom access token is valid, yet fetching a meeting's assets over the Zoom MCP server still fails. What else should I look at?**

Three causes account for most of these failures, according to the troubleshooting guide in the Zoom plugin for Claude. The first is a missing scope: the `get_meeting_assets` tool requires `meeting:read:assets`, and a valid token may not include it. The second is the identifier, where a `meetingId` was guessed instead of using the meeting's correct UUID or numeric ID. The third is permission, meaning the user does not have access to that meeting's assets.

Check the token's scopes, confirm where the `meetingId` value came from, and verify that the user can access that meeting's assets.